**How do I get from a Claude citation's block numbers back to the list of chunks I sent? Off-by-one errors worry me.**

Treat the numbers as a half-open range. When the Claude API cites a custom content document (one whose text blocks you chunked yourself), it returns a `content_block_location` citation. Its `start_block_index` is 0-indexed, so your first block is number 0. Its `end_block_index` is exclusive, meaning that the block at that position is not part of the citation. A citation covering only the first block reads start 0, end 1. Python slices follow the same convention, so no adjustment is needed:

```python
chunks = ["First chunk", "Second chunk"]
citation = {"start_block_index": 0, "end_block_index": 1}

cited = chunks[citation["start_block_index"]:citation["end_block_index"]]
# ["First chunk"]
```